**The `export_type` field on data export activities**

`export_type` is an optional field on three activities in the Compliance API feed (`GET /v1/compliance/activities`): `org_data_export_started`, `org_data_export_completed` and `org_data_export_accessed`. Its value is `"conversations"`, `"workbench"`, `"unspecified"` or null. On `org_data_export_completed` it names the data set that was exported, and on `org_data_export_accessed` it names the data set that was downloaded. For those two activities, records written before the field was introduced do not include it.

```json
{ "type": "org_data_export_completed", "export_type": "conversations" }
```